**Q: I was taught that system instructions for Claude only go at the very top of a request. Is that still the only place?**

No. Claude Platform supports mid-conversation system messages: a system instruction that you add partway through a conversation.

Adding one changes neither the top-level system prompt nor the cached prefix that comes before it. The second point matters if you use prompt caching, which reuses an earlier prompt prefix to lower processing time and cost. Say a travel-planning chat is twenty turns in and your app decides that prices should now appear in euros. You insert that instruction at the current point in the conversation, and everything ahead of it stays exactly as it was cached.